An operations technician looks after a meeting bot whose link to Zoom sometimes drops. She would like to adjust how it connects, retries and stays alive, and wants to know which settings exist for that.

For Zoom RTMS, the reference file in the partner-built Zoom plugin for Claude (anthropics/knowledge-work-plugins) lists seven connection-tuning environment variables, all optional:

```
RTMS_CONNECTION_TIMEOUT_MS
RTMS_CONNECTION_MAX_ATTEMPTS
RTMS_CONNECTION_RETRY_DELAY_MS
RTMS_RECONNECT_MAX_ATTEMPTS
RTMS_RECONNECT_BASE_DELAY_MS
RTMS_KEEPALIVE_INTERVAL_MS
RTMS_KEEPALIVE_TIMEOUT_MS
```

By name they fall into three groups: three begin with `RTMS_CONNECTION`, two with `RTMS_RECONNECT` and two with `RTMS_KEEPALIVE`. The reference, `skills/rtms/references/environment-variables.md`, gives the names only, without default or recommended values. It keeps them apart from the standard `.env` keys, such as credentials, which are required depending on the mode.